**Questions and answers: spending effort only where it pays on the Claude API**

Effort (`output_config.effort`, on Claude models that expose it) scales thinking and tool-call depth. An effort sweep runs the same requests at each level, and a mixed result means that only some tasks need the higher level.

*My sweep is mixed. What are my options?*
You can escalate after the fact by re-running failed tasks at higher effort, or decide up front by raising effort only on the user turns that need it.

*What does re-running failures require?*
It needs a usable failure signal: tests, a checker or a validator. Everything runs at a low setting first. Anthropic's coding runs matched or slightly exceeded the all-higher-setting pass rate this way at a little over half the cost, failed cheap attempts included.

*Will it improve my quality?*
Use it to save money and do not count on a lift. Include the checker's cost in the total, and remember that failed tasks take twice the wall-clock time.

*What does varying effort per turn require?*
Something must identify the hard turns in advance. That can be the task type, if the application knows it, or a classifier, in which case its expense and its errors belong in the accounting.

*Does switching effort between turns break prompt caching?*
The per-message form of effort preserves the cached prefix, so use it where it is accepted. Routine turns stay at the lower setting.

*How do I know per-turn effort worked?*
Validate it on your eval as you would any cost tradeoff, reading quality and cost together.